# Migration review notes: moving a Claude apps gateway to Bedrock in AWS GovCloud (US)

An operator changed a Bedrock upstream's `region` to `us-gov-west-1`, updated the IAM permissions, set `AWS_USE_FIPS_ENDPOINT=true` to put model requests on the FIPS endpoint, and kept an upstream outside GovCloud. The review of the Claude apps gateway's `gateway.yaml` found four open items.

**Model requests aren't on the FIPS endpoint.** `AWS_USE_FIPS_ENDPOINT=true` doesn't move them. The upstream's `base_url` must be `https://bedrock-runtime-fips.<region>.amazonaws.com`.

**No models are mapped.** Every served model needs a `models` entry whose `upstream_model` holds its `us-gov.` inference profile, keyed by the upstream's name. An upstream with no `name` field is keyed as `bedrock`. Turning off the built-in list exposes only these entries:

```yaml
auto_include_builtin_models: false
models:
  - id: <model-id>
    upstream_model:
      bedrock: us-gov.anthropic.claude-sonnet-5
```

**Claude Code's own models may be missing.** The block should include Claude Code's default model and the Haiku model it uses for background tasks. When it omits either, a policy is needed: `availableModels` lists the `id` of each `models` entry, and sessions start on a model the policy allows. If this is the gateway's first policy, it can turn off settings from other managed sources.

**Conversations can leave GovCloud.** Because an outside upstream is still listed, a developer's whole conversation can be sent there without notice. The fix is a `groups` list on every upstream, arranged so that each developer's groups appear only on upstreams inside GovCloud or only on upstreams outside it. The gateway server needs v2.1.314 or later for this.